**Which models keep compaction when customers choose the host?**

*I maintain an open-source chat tool. Users plug in whichever Claude host they have, and I'd like defaults where auto-summarizing works broadly.*

Nine models have Messages API threshold compaction (beta), the summarization that starts at a token trigger, on all five of these platforms: the Claude API, Amazon Bedrock, Amazon Bedrock (bedrock-runtime), Claude Platform on AWS, and Claude Models on Google Cloud (Anthropic managed).

- Claude Opus 5.5, Claude Opus 5, Claude Opus 4.8 and Claude Opus 4.7
- Claude Sonnet 5.5 and Claude Sonnet 5
- Claude Haiku 5.5
- Claude Fable 5.1 and Claude Fable 5

Requests opt in with a `compact_20260112` edit in `context_management.edits`. For a model outside these nine, check the individual platform, because coverage varies.